**Q: We have Macs and Windows PCs on Claude Desktop on 3P, and the token script for our plugin marketplace lives at a different path on each. Can I list both paths?**

Not in one entry, because each marketplace entry takes a single `credentialHelper` path. How you split it depends on how the configuration reaches devices. With device management, put each operating system's path in that system's profile or registry policy. In the Enterprise Admin Console, use per-group permission policies to give each group of users its own marketplace list.

Wherever the helper goes, install it in a folder that only administrators can change. On Windows, a folder under `C:\Program Files` is one example.